**Q: I'm planning a fairly big improvement to the Amazon Bedrock edition of Anthropic's Prompt Engineering Interactive Tutorial. I figure it's best to build the whole thing first and let the pull request speak for itself. Sound right?**

No, for significant work the contributing guidelines ask you to open an issue and discuss it first. The maintainers' stated reason is "we would hate for your time to be wasted." That discussion is one of three things to ensure before sending a pull request to the Bedrock edition in the anthropics/courses repository. The other two are working against the latest source on the *main* branch, and checking both open and recently merged pull requests in case someone else has already addressed the problem.